**Q: What's the URL for creating a memory store for Managed Agents on Bedrock?**

In the Claude API beta on Amazon Bedrock, you create a Managed Agents memory store, which is a named container for agent memories, by sending a `POST` request to the path `/anthropic/v1/memory_stores`. The host is regional and takes the form `https://bedrock.$AWS_REGION.amazonaws.com`, where `$AWS_REGION` stands for your AWS region. Put together, the request line is:

```
POST https://bedrock.$AWS_REGION.amazonaws.com/anthropic/v1/memory_stores
```

Keep the `/anthropic` prefix in front of `/v1` when you build the path. The JSON body needs at least a `name`, and a successful call responds with status 200 and the new memory store object.